Other skills in Anthropic's Small Business plugin locate the owner's profile by heading match, which means a renamed heading or altered field name is not allowed. The profile lives in the Cowork session memory directory, and when a memory file is already present, everything outside the profile block stays as it was while the block is appended or updated. The `smb-onboard` skill sets these rules for Claude and fixes the heading as `## Business context`.